**Q: If I rename our live Sign in with Claude app, does the old name stay up until Anthropic okays the new one?**

No. A new name, logo, or homepage saves at once and sends the live OAuth app back to review. People can usually keep signing in during that review, but they see your homepage's hostname where the name and logo would be.

Two outcomes cut access to test users only: Anthropic declines the change, or 14 days pass without approval. Making another edit doesn't restart those 14 days. A new homepage hostname is stricter and limits sign-in to test users until it's approved. Organizations with invoiced billing need no review for changes, and members of an organization-only app can sign in during a change's review. Sign in with Claude is a beta service.